The crash log of a cookbook-formatting service shows an uncaught `ValueError`, although the developer had guarded the line that reads the finished message. Claude Opus 5.6 was streaming a long recipe into a tool declared with `"eager_input_streaming": True`, the Claude API setting that streams tool inputs as they are generated.

The guard sits in the wrong place. When the Python SDK cannot parse tool-input JSON at all, it raises `ValueError` from the stream iterator, so the `try` must enclose the whole stream:

```python
while True:
    try:
        with client.messages.stream(
            model="claude-opus-5-6", max_tokens=64000, tools=tools, messages=messages
        ) as stream:
            for event in stream:
                ...
            response = stream.get_final_message()
        json_retries = 0
    except ValueError:
        json_retries += 1
        if json_retries > 2:
            raise
        continue
    ...
```

Replying with an error `tool_result` is not possible here. The exception comes before the `tool_use` block completes, which leaves no `tool_use_id` to answer. The turn is re-issued instead, a limited number of times.